Everything worked on Friday. On Monday, with no deploys or configuration edits in between, an IT administrator at an architecture firm finds Claude's coding sessions failing at startup and starts hunting for a change that nobody made.

The firm's Claude Code self-hosted environment (public beta on Team and Enterprise plans) runs sessions on in-house runners with the Anthropic git proxy, enabled by `--use-anthropic-git-proxy`. The runner log shows `the server withheld Anthropic-managed git for this session`. Anthropic decides per session whether to serve git, and a runner that worked before can fail this way with no change on the operator's side.

The administrator should first check the session's repositories, since one on another git host prevents serving. If every repository is on github.com, she reports the failure to her Anthropic account team with the session ID from the `withheld` line. Anthropic records the reason on its side.